**Moving a refused request between clouds**

A team that runs Claude on more than one cloud may want to take a refusal from one and redeem its fallback credit (beta) token on another. That fails where a token redeems only on its issuing platform, is tied to the caller identity and accepts nothing but the unchanged request. Those three conditions describe Amazon Bedrock and Claude Models on Google Cloud (Google managed). Where the tie is to the organization and workspace, as on the Claude API, the cloud platform is Microsoft Foundry.